On the train home, Elise, a museum curator, rewrote two paragraphs of an exhibition proposal by hand. Claude had earlier asked her to describe changes instead of making them herself. She now asks Claude to read the new version and wonders whether her rewrites will count for anything later.

The doc-coauthoring skill, a co-writing workflow for Claude in Anthropic's anthropics/skills GitHub repository, covers this case in its Iterative Refinement step, where a drafted section is revised from feedback. If the user edits the doc directly and asks Claude to read it, the skill tells Claude to mentally note the changes they made and keep them in mind for future sections. The reason it gives is that those changes show the user's preferences.

Claude is therefore to read Elise's version, note what she altered, and bear it in mind for the sections still to come.